**Which commands in the commercial-legal plugin review a contract, check renewals, and get an issue to an approver?**

The Commercial Counsel plugin in Anthropic's claude-for-legal repository has one command for each job:

```
/commercial-legal:review [file]
/commercial-legal:renewal-tracker
/commercial-legal:escalation-flagger
```

`/commercial-legal:review [file]` reviews a vendor agreement, NDA or SaaS subscription against your team's playbook. `/commercial-legal:renewal-tracker` shows what is renewing in the next 90 days and when the cancel-by deadlines fall. `/commercial-legal:escalation-flagger` matches an issue to the escalation matrix, routes it to the right approver and drafts the ask.